In a litigation-prep app, Claude summarizes deposition transcripts through the Claude API. The developer's home-made test counts words shared with a lawyer's reference summary. It marks down a summary that says "the tenant ended the agreement early" when the reference says "lessee terminated prior to expiry", although both mean the same thing.

Contextual embedding similarity handles that mismatch, because it compares meaning. The method has two steps:

1. Create an embedding, which is a vector representation of text, for the generated summary and another for the reference summary.
2. Calculate how similar the two embeddings are, often with cosine similarity.

A higher score indicates that the generated summary captures the semantic meaning and context of the reference, even where the exact wording differs. The developer can add this score to the empirical evaluation used to test and optimize the summarization prompt.